# Design note: layering custom roles on Claude Enterprise plans

## The rule behind the design

Custom roles on Claude Enterprise plans are assigned to groups, never directly to individual members. A member whose role is set to "Custom" may belong to several groups, and the permissions of those groups' roles add together. When any one role grants a feature, the member has it, provided the feature is enabled at the organization level.

## The pattern

The additive model is intended for layers. A base role covers common features, and further roles add specific capabilities and admin permissions.

| Group | Role | Grants |
|---|---|---|
| All Users | Standard Access | Web search, memory |
| Engineering | Developer | Cowork, Claude Code |

Someone in both groups ends up with four capabilities: web search, memory, Cowork, and Claude Code.

Each link between role and group can be set with the groups selector on the role in **Organization settings > Roles**, or while creating or editing the group in **Organization settings > Groups**.

## Consequences

**A role can't subtract.** Suppose a "Restricted" role leaves web search off and is assigned to a group whose members are also in All Users. Those members still have web search, because Standard Access grants it. A feature that only some people should have belongs in an added role, not in the base role.

**Mobile app restrictions work the other way.** If any of a member's custom roles restricts the Claude Mobile apps, the restriction holds regardless of the other roles.

**Removing a layer removes only what was unique to it.** "Delete role," in the role's menu, strips its permissions from every group it was assigned to. Members keep any permission that another of their roles also grants.